**Decision Guide: Does the Cloud Provider Limit Fine-Grained Tool Streaming?**

Use this guide when an application needs a large tool parameter, such as a document or a block of code, to start arriving sooner. Fine-grained tool streaming on Claude Platform does this by skipping the API's buffering and JSON validation of tool input. It is enabled per user-defined tool with `eager_input_streaming` set to `true` on a streamed request.

**If you run on Amazon's cloud,** the feature does not force a choice among offerings. Claude Platform on AWS supports it, Amazon Bedrock supports it, and Amazon Bedrock (bedrock-runtime) supports it.

**If you run on Google Cloud,** the management model makes no difference to availability. Claude Models on Google Cloud (Google managed) has the feature, and so does Claude Models on Google Cloud (Anthropic managed).

**If you run on Microsoft Foundry or call the Claude API directly,** the feature is available there too. With these two, the count comes to seven platforms, each offering it through the Messages API.

**If you are still choosing a model,** pick it on other grounds, because every Claude model supports fine-grained tool streaming.

The decision that remains concerns your client. Without server-side validation, the accumulated input can be partial or invalid JSON, and a `max_tokens` stop reason can cut a parameter off midway. Turn the feature on when earlier fragments are valuable and your code guards the parse. Omit the field, and send no `fine-grained-tool-streaming-2025-05-14` header, when you prefer standard buffered streaming.